Passing a command check in application code does not mean a shell command requested by Claude is contained. With the Claude API bash tool, where your application runs the commands Claude asks for, a validator only trips on obvious mistakes. Anthropic's own example check, which looks for shell operators written as separate words, lets `cat data.txt|grep x` through. Do not treat validation as the boundary that enforces your limits. That role belongs to isolation: put the entire session in a virtual machine or a container.